A valuation specialist has a grid of share prices under different discount and growth assumptions and must decide which assumption runs down the side. The DCF (discounted cash flow) sensitivity chart in Task 4 of the initiating-coverage skill, in Anthropic's anthropics/financial-services repository, puts WACC (weighted average cost of capital) values in the rows, on the y-axis. Terminal growth rates go in the columns, on the x-axis. The price-per-share matrix `dcf_sensitivity`, taken from the Task 3 valuation, is loaded into a pandas DataFrame.

```python
df = pd.DataFrame(dcf_sensitivity,
                  index=[f'{w}%' for w in wacc_values],
                  columns=[f'{g}%' for g in terminal_growth])
fig, ax = plt.subplots(figsize=(8, 6))
```

The index and column names add a percent sign to each rate. The figure is 8x6, titled "Figure 28 - DCF Sensitivity Analysis ($/share)", and saved as `chart_28_dcf_sensitivity_heatmap.png`.